Mei-Ling reviews dependencies for a company whose desktop team is adding video meetings to a Mac product. An engineer has handed her a guide to follow, and her first question is which release of Zoom's kit the advice was actually compared with, so that she can set it beside the version the team downloaded.

The Meeting SDK macOS Guide, part of the partner-built Zoom plugin in Anthropic's knowledge-work-plugins repository, records this in its validation snapshot. The local package checked was:

```
zoom-sdk-macos-6.7.6.75900
```

That package of the Zoom Meeting SDK for macOS came with `ZoomSDKSample` and native macOS app sources. Mei-Ling can compare the team's package name against `zoom-sdk-macos-6.7.6.75900` and note in her review whether the two match. The guide names only this one package as checked.